`@zoom/meetingsdk-react-native` is the wrapper package for embedding Zoom meetings in React Native iOS/Android apps. The `zoom-meeting-sdk-react-native` skill, in the partner-built Zoom plugin in anthropics/knowledge-work-plugins, lists six core APIs on its surface:

```
initSDK(config)
isInitialized()
updateMeetingSetting(config)
joinMeeting(config)
startMeeting(config)
cleanup()
```

Four of them take a `config` argument, while `isInitialized()` and `cleanup()` are shown with none. The skill's fuller reference is `references/wrapper-api.md`.